**Missing, null, and empty: three inputs, two outputs**

Canonicalization code for the beta Access Transparency transparency log must decide what to write when a served event lacks a value such as `reason_code`. If the Claude Compliance API's Activity Feed leaves the key out, the code writes the key with `null`. If the feed serves `null`, the code writes `null` as well. If the feed serves `""`, the code keeps `""`, since an empty string and `null` are distinct. This handling applies to the required fields of a leaf version, the fixed field set behind each log entry.